Scientific-problem-selection, a skill in Anthropic's Bio-Research plugin, lists seven key design principles. Conversational entry offers three clear starting points. Thoughtful interaction means asking clarifying questions, with low confidence prompting additional input. Literature integration uses PubMed searches at strategic points for validation. Concrete outputs means every skill produces tangible 1-2 page documents. Building specificity lets detail emerge through targeted questions. Flexibility lets the skills work independently, sequentially or iteratively. Scientific rigor requires that claims about generality and feasibility be evidence-based.